**Worked example: layering two custom roles on a Claude Enterprise plan**

An Enterprise organization wants everyone to have web search and memory, while engineers also get Claude Cowork and Claude Code. Custom roles, which are permission sets that govern members whose role is set to "Custom," handle this through layering: a base role carries the common features, and further roles add specific capabilities and admin permissions.

**Setup.** The admin builds a "Standard Access" role with web search and memory, and a "Developer" role with Cowork and Claude Code. A custom role can't be given straight to a person, so each one goes to a group. In Organization settings > Roles, the admin clicks "Standard Access," chooses the "All Users" group in the groups selector, and clicks "Save role." "Developer" is attached to the "Engineering" group, either the same way or while creating or editing that group in Organization settings > Groups.

**Result.** An engineer who belongs to both groups receives all four features: web search, memory, Cowork, and Claude Code. Permissions are additive, which means the member gets the union of what all their roles grant. "Standard Access" leaving Claude Code off does not cancel the grant from "Developer," because one role never removes what another gives. Mobile app restrictions work the other way: a restriction in any one of the member's custom roles applies.

**Check.** The admin goes to Organization settings > Members, opens the "⋮" menu at the right of the engineer's row, and selects "View effective role." It shows the combined capabilities, admin permissions, and connectors, along with the role behind each. The same option exists for a group under Organization settings > Groups.